**Q: The `prompt_cache` object has a lot of fields and my Claude Code status line is tiny. Which ones are worth showing? Can I see the rest somewhere else?**

Short status lines typically display one or two of them. `warm` (whether the cached prefix is still within its lifetime, or TTL) and `hit_ratio` (cache reads as a fraction of all input tokens this session) give the most direct summary of cache state:

```bash
jq -r '.prompt_cache.hit_ratio // empty'
```

The same statistics are available in the terminal: run `/usage` and look at the `Prompt cache (main)` line. The `prompt_cache` object requires Claude Code v2.1.251 or later.